Two kinds of instruction reach Claude in the Claude Managed Agents beta, and they belong in different places. A description of the work, such as a request to fix a failing test, goes in a user message. A definition of who the agent is and how it behaves, such as "You are a helpful coding agent.", is the system prompt, which the agent configuration stores in its `system` field.